# How to fetch recently changed Claude Academy enrollments

A Claude Enterprise organization can read only the course enrollments that changed since a given time, using the Admin API endpoint `GET /v1/organizations/academy/enrollments`.

**1. Know what counts as a change.** An enrollment's `updated_at` is the latest of these moments: when Claude Academy recorded it, when its status or badge last changed, and when the member moved it to your organization. The separate `created_at` field is when the member first enrolled.

**2. Sort by update time.** Results are ordered by `created_at`, descending, unless you say otherwise. The time filters need `order_by=updated_at`. Add `order=asc` to read oldest changes first.

**3. Set the window.** Use `updated_at[gte]` or `updated_at[gt]` for the start, and `updated_at[lte]` or `updated_at[lt]` for the end. The value must include a time zone.

```http
GET /v1/organizations/academy/enrollments?order_by=updated_at&order=asc&limit=1000&updated_at[gte]=2026-10-08T18:04:10Z
```

Here `limit=1000` asks for the largest page. The parameter accepts 1 to 1,000 and defaults to 20.

**4. Follow the pages.** Take `next_page` from the response and send it as `page`, repeating the same filters and order. Stop when `next_page` is `null`.

**5. Tolerate overlap.** The two start filters can return enrollments that last changed slightly before the time you gave. Store records by `id`, so that one you have already seen overwrites its earlier copy instead of becoming a duplicate.

**6. Pace the requests.** Send them one at a time, because this endpoint has its own rate limit besides the Admin API's. After a 429, pause for the number of seconds in the `retry-after` header before trying again.